**Planning CI build jobs: which customizations mean an image build on each release?**

*I maintain self-hosted Claude Managed Agents on Kubernetes for several teams with different setups, and I want build jobs that trigger per upgrade.*

Three customizations need a build and push every time you upgrade:

1. **Egress gateway.** Build its image and give it the same tag as the new release's other images.
2. **Your own sandbox image.** Compare your Dockerfile with `kubernetes/sandbox/Dockerfile` in the new archive, then rebuild.
3. **Files API**, if you copy files in and out of sandboxes. Build `cma-filesync` from the new archive.

Each job is needed only for deployments that use that customization. Run the builds while the old release is still running.